A freelance developer keeps a retry script around Claude Code because her main model is sometimes overloaded during long evenings of work. When that happens, she relaunches on another model by hand.

A fallback model chain replaces the script. It is an ordered list of models that Claude Code tries when the primary model is overloaded, unavailable, or returns another non-retryable server error:

```bash
claude --fallback-model sonnet,haiku
```

To keep the list across sessions, she can use the `fallbackModel` array in settings; the flag takes precedence over it. Claude Code tries each entry in order until one accepts the request. If an entry can't be reached either, such as a retired model still pinned in settings, the request moves to the next entry in the same way. The chain holds at most three models after duplicates are removed, and rate-limit and transport errors leave her on the current model.